A mobile developer wrote instructions for checking that offline data has been reconciled with the server. She saved them as `.claude/skills/Synced/SKILL.md` in her repository, and Claude Code behaves as if the file weren't there.

The folder name is the cause. In Claude Code, a skill is a folder with a `SKILL.md` instruction file, and `synced` is a reserved folder name in any capitalization, so `Synced` and `SYNCED` are off limits as well. Claude Code uses `~/.claude/skills/synced/` for skills downloaded from claude.ai, and it skips a skill authored under that name in the enterprise, personal, and project locations. Moving the folder to her home directory wouldn't help. Renaming it does:

```bash
mv .claude/skills/Synced .claude/skills/sync-check
```

The directory name becomes the command unless the frontmatter sets `name`, so she then types `/sync-check`.